**Priced-in growth and total company size as valuation tests**

How much growth does today's share price assume, and does the company's trajectory make that assumption reasonable? Does the total market cap fit the size of the business and its peer group? A valuation prepared under Task 3 of initiating-coverage, the equity-research skill in the anthropics/financial-services repository, is expected to answer both questions. The question on growth belongs to the Implied Growth Check, and the question on size belongs to Market Cap Reasonableness, the third and fourth of seven sanity checks.